**Q: We run Claude Code non-interactively with transcript writes suppressed. A resume keeps failing with `cannot resume into worktree`, even on a recent version. How do I get past it?**

Normally Claude Code clears the worktree binding, the session's link to its git worktree, before exiting with that error, so the next resume proceeds without isolation. With transcript writes suppressed, the clear can't be saved, and the error tells you the same command will be refused again.

The error names two ways to continue without the worktree: pass `--fork-session`, or start a new conversation. Repeating the unchanged command won't help. This applies to `claude -p` runs and to the Agent SDK.